An online cooking school switches its lesson-planning helper from Claude Opus 5.5 to Claude Opus 5.6 on Amazon Bedrock's `bedrock-runtime` endpoint. Only the model ID changed, yet Bedrock now rejects the requests.

Claude Opus 5.6 is a Covered Model, one of a group that requires 30-day data retention unless the account qualifies for zero data retention. That requirement has to be met before the first call. Unless Anthropic or AWS has confirmed the account for zero data retention, Opus 5.6 runs only in a retention mode that keeps prompts and responses, such as `aws_review`. With retention off and no such confirmation, Bedrock refuses the request.

The school can turn on 30-day retention by opening the model's card among AWS's Anthropic model cards and following its instructions. The setting covers the AWS account in each region where it is set, and a project can have its own setting.